# Worked example: repairing a Claude history after deleting injected text

An agent built on the Claude Messages API with `claude-fable-5-1`, a model with preserved thinking, stores this history:

| Array index | Role | Content |
|---|---|---|
| 0 | user | task description |
| 1 | assistant | `thinking`, text |
| 2 | user | pasted page with injected text |
| 3 | user | follow-up question |
| 4 | assistant | `thinking`, text |

The developer deletes the injected text from message 2 and adds a new user turn. The request returns a 400 error containing "The block is bound to a different conversation", because the prefix check found that content before a thinking block differs from when Claude produced it.

**Locating the cause.** The change always sits before the first block that the API names, which fits the edit at index 2. The message can also state what differs, such as `system`, `tools` or the first differing message. That sentence helps a person, but its wording isn't fixed, so code shouldn't depend on it.

**Choosing the fix.** Setting `prefix_mismatch_behavior` to `"drop_block"` (beta header `thinking-binding-controls-2026-08-01`) would leave the thinking in the stored history. After removing injected text, a secret or personal data, the thinking is removed by hand.

**Choosing the blocks.** Messages 2 and 3 share a role, and the error counts the second as part of the first. The position it reports can therefore be lower than the array index, as also happens with `role: "system"` messages. An `input_transformations` entry's `path` differs: it counts each message separately. For such a history, every thinking block goes:

```python
THINKING = ("thinking", "redacted_thinking")
for m in messages:
    if isinstance(m["content"], list):
        m["content"] = [b for b in m["content"] if b["type"] not in THINKING]
```

The developer saves the edited history and resends it.